**Isn't Claude for Teachers just a lesson plan generator? What I really want is regular feedback on how I teach.**

Lesson planning is only part of it. Claude for Teachers can also analyze your teaching and coach you on it, working from each day's lesson. That coaching runs on a schedule that you set. In one example routine, an elementary school teacher has Claude review the day's lesson from a TeachFX recording every school day at four and report what worked and what to adjust. Four o'clock was that teacher's choice, and the schedule for your own routine is up to you. Claude for Teachers is free for verified US K-12 educators.